Preparing a demand letter produces three kinds of record: the context, strategy, leverage and privilege filters gathered beforehand; the letter and its later iterations; and a post-send list of delivery, copies, calendared deadlines and follow-up. Anthropic's litigation-legal plugin, in the claude-for-legal repository, stores these respectively as `intake.md`, `draft-v1.docx` (followed by v2 and v3 when the letter is iterated) and `checklist.md`. All three sit together in a folder dedicated to that one letter, at the path `demand-letters/[slug]/`.